**Enabling the Claude Compliance API under Centralized Management**

*Question:* Our Claude Enterprise parent org is enrolled in Centralized Management. I've been looking in Organization settings > API to activate the Compliance API. Wrong place?

*Answer:* For your setup, yes. With a parent organization enrolled in Centralized Management, the Compliance API gets turned on at admin.claude.com > API keys, and an Owner of the parent organization does it. Organization settings > API is the location in the standard Claude Enterprise case, where only the Primary Owner can enable the API. The admin.claude.com > API keys page is also where a parent Owner creates Compliance API keys that cover every linked organization.